**I see both `::with(...)` and `->withData(...)` in Claude PHP samples. We're writing a style guide, so which one should be the house rule?**

Make the static `with` constructor your default, since it is the recommended way to initialize value objects in the Anthropic PHP SDK. Value objects are classes such as `Base64ImageSource`, and `with` fills them through named parameters in a single call. The builder style is also provided: you instantiate the class and call a method like `withData` on it.

```php
// Recommended; "..." stands for the remaining named parameters
Base64ImageSource::with(data: 'U3RhaW5sZXNzIHJvY2tz', ...)

// Builder alternative
(new Base64ImageSource())->withData('U3RhaW5sZXNzIHJvY2tz')
```

Existing builder code is valid and doesn't need rewriting to keep working.